**Knowing what you have before leaving Claude Enterprise**

Five areas each need a single named owner in a migration to Claude Desktop on 3P (Claude Desktop with a third-party inference provider): communications and training, network, identity, device management, and the cloud account. Admins also need a written picture of the current Claude Enterprise organization: who the users are, which projects are shared, which skills and connectors are in play, and which custom roles, restricted models, and access programs exist. Developers on the Claude Code CLI get counted too, with their cloud sessions, claude.ai connectors, and server-managed settings noted. All of this is Phase 1, planning for migration.